Row order matters when the Claude Cookbook's "Cost Optimization on the Claude API" notebook compares agent configurations: whichever `(label, trials)` pair comes first sets the cost baseline. All other rows report a percentage change computed as `cost / base - 1`. Pass rate, per-task cost and request count are means over a configuration's trials, each a dict holding `correct`, `n`, `per_task` and `turns`. This logic belongs to the notebook's Python helper `results_table()`, which derives the baseline as follows:

```python
base = sum(t["per_task"] for t in rows[0][1]) / len(rows[0][1])
```